**Side by side: image work for the Helm chart and for a spawn script**

Two of the ways to run one sandbox per session in self-hosted Claude Managed Agents (beta) ask for different image work.

**The `cma-sandboxes` Helm chart on Kubernetes.** Anthropic publishes a ready sandbox image: Alpine Linux carrying `bash`, `curl`, `jq`, and the `ant` CLI. If those four suffice, nothing needs building. Agents can't add packages once a session is underway, since the root filesystem is read-only and the user is non-root. Adding Git, Python, or another tool means building both images from the repository at the release's tag, not the sandbox image alone. Push them as `cma-dispatcher` and `cma-sandbox`, tag them with the chart's version, and set `image.registry` to your registry. Any pinned digests must be those of your builds.

**A spawn script on any platform.** Here you build a sandbox image on a base of your choosing that provides `/bin/bash`, and you install `ant` in the Dockerfile:

```dockerfile
ARG ANT_VERSION=2.24.0
ARG TARGETARCH
RUN ARCH=$([ "$TARGETARCH" = "arm64" ] && echo arm64 || echo amd64) && \
    curl -fsSL "https://github.com/anthropics/anthropic-cli/releases/download/v${ANT_VERSION}/ant_${ANT_VERSION}_linux_${ARCH}.tar.gz" \
    | tar -xz -C /usr/local/bin ant
```

`ARCH` resolves to `amd64` unless the `TARGETARCH` build argument is `arm64`. In place of the chart's dispatcher, `ant beta:worker poll --on-work ./spawn.sh` claims work on the host and invokes your script once for every claimed item. The script launches a new sandbox for that session and forwards its details.

Anthropic's NVIDIA OpenShell sandbox example takes the spawn-script route. It lives at `managed-agents/self-hosted-sandboxes/openshell` in the `anthropics/claude-quickstarts` repository and illustrates how to stop a sandbox from sending data out through `api.anthropic.com`.